**What can a Compliance API key delete?**

*I have a cleanup job to write against Claude's Compliance API. Which permission lets a key remove things, and which things?*

Deletion is granted by the scope `delete:compliance_user_data`, which you select when creating a Compliance Access Key in claude.ai. A key holding it can delete four kinds of user data: chats, files, projects and code artifacts. These deletions are permanent.

Of the four scopes available on a Compliance Access Key, this is the only one that deletes; the other three grant reads. A key with `read:compliance_user_data` can view chats, files and projects, but it cannot remove them unless it was also created with the delete scope.